A mobile studio wants an agent that reviews its app's source code and reports accessibility problems in a written summary. The agent never has to change a file in the repository.

When a GitHub repository is mounted in a Claude Managed Agents (beta) session, code in the sandbox can use the repository's token to fetch from it and push to it for the whole session. The token's permissions therefore set what the agent can do to the code.

The studio should create a fine-grained GitHub token with the minimum permissions and leave out write access, because this agent only reads. Write access is worth granting only if the agent must push, for example if the studio later asks it to commit fixes. Network limits are no substitute: attached GitHub repositories stay available to the agent regardless of the environment's `allowed_hosts`.